On-demand compaction, a beta enabled with `compact-2026-09-04`, summarizes earlier messages in an append-only way, so that under preserved thinking the `thinking` blocks in kept turns remain valid. A request asks for it with this field:

```json
"compaction": {"type": "summarize"}
```

Five platforms offer the append-only form: the Claude API, Claude Platform on AWS, Google Cloud Vertex AI, Microsoft Foundry and Claude in Amazon Bedrock (`bedrock-mantle`). The models that support it are not the same on each platform.